**The decision rubric of the Prior Authorization Review Skill**

Anthropic's anthropics/healthcare repository on GitHub includes the Prior Authorization Review Skill, a Claude Code skill for health insurance payer organizations. It processes prior authorization (PA) requests submitted by healthcare providers, validates medical necessity against coverage policies, and produces proposed decisions that a payer professional reviews and signs off. The rules behind those proposals live in one file, `plugins/healthcare/skills/prior-auth/references/rubric.md`, titled the Prior Authorization Decision Rubric.

The rubric defines how three kinds of recommendation are generated: APPROVE, PENDING and DENY. It opens with an instruction addressed to Claude: "Before making any decision, always read this file first to understand the current policy." The wording "current policy" matters because organizations can edit the rubric to change its decision logic.

As published, the rubric's default policy is called Lenient Mode. Its goal has two halves: request additional information instead of denying, and approve only when a request is clearly supported. The second half shows up in the decision table, where exactly one row leads to APPROVE. That row applies when all required criteria are MET, and the reason given is that the clinical evidence supports medical necessity.

The first half explains how ambiguity is handled. When a case is unclear or uncertain and no determination can be made, the rubric assigns PENDING, which it calls the "default safe choice". The skill's README describes the same stance: in default mode the AI recommends APPROVE or PEND only and never recommends DENY. The README also states that all outputs are draft recommendations and that the payer organization remains fully responsible for final authorization decisions.